Priority Tier on the Claude Messages API requires a Priority Tier commitment, and Anthropic no longer sells these commitments. Priority Tier is the service tier whose requests are prioritized over all others, and a commitment is the agreement that sets its token capacity, duration, and model version. Organizations with an existing commitment can continue using the tier through their contract end date. Anyone who needs guaranteed capacity should contact Anthropic sales.